Every prompt in a school cafeteria's PHP ordering site ends with "answer only in JSON," yet the developer wants a fixed shape without writing a class for it. Structured outputs on the Claude API fit this need: Claude's response follows a JSON schema sent with the request. In the Claude PHP SDK, the schema is an associative array nested two layers deep. The array goes into `JSONOutputFormat::with(schema: ...)`, that object goes into `OutputConfig::with(format: ...)`, and the result becomes the `outputConfig:` named argument of `$client->messages->create()`.

```php
use Anthropic\Messages\OutputConfig;
use Anthropic\Messages\JSONOutputFormat;

$client = new Client();

$message = $client->messages->create(
    maxTokens: 1024,
    messages: [['role' => 'user', 'content' => 'Extract the order: Mia wants the pasta, no dessert.']],
    model: 'claude-opus-5-6',
    outputConfig: OutputConfig::with(format: JSONOutputFormat::with(schema: [
        'type' => 'object',
        'properties' => [
            'student' => ['type' => 'string'],
            'meal' => ['type' => 'string'],
            'dessert' => ['type' => 'boolean'],
        ],
        'required' => ['student', 'meal', 'dessert'],
        'additionalProperties' => false,
    ])),
);
```

Each object in the schema needs `additionalProperties` set to `false`, and unsupported schema features return a 400 error.